**Q: I pressed `←` in a conversation to open agent view, then dispatched a task into another directory. Whose permission mode wins?**

For a session dispatched from a Claude Code agent view (research preview) opened with `←`, Claude Code uses the first of these that applies:

1. The target directory's `permissions.defaultMode` setting
2. The permission mode of the session you came from

Two limits apply to the first item. A `defaultMode` of `auto` or `bypassPermissions` takes effect only when it comes from managed settings, a `--settings` file, or `~/.claude/settings.json`. Also, Claude Code refuses a `defaultMode` from the project's `.claude/settings.json` or `.claude/settings.local.json` if it selects a more permissive mode than the one your original session was in.